# Case study: forty invites sent to the wrong domain in Claude Enterprise

An administrator scripted 40 invitations to a Claude Enterprise (claude.ai) organization through the Admin API, calling `POST /v1/organizations/invites` once per address. The spreadsheet behind the script had a misspelled email domain. The organization had no single sign-on configured, and that is the only way to join other than accepting an invite, so the new hires could not get in until the mistake was fixed.

**What the bad run left behind.** Each call sent an invitation email and produced an invite with the status `pending`. The organization's plan drew on a finite pool of purchased seats, and on such a plan a pending invite holds a seat even though nobody has accepted it. All 40 free seats were taken.

**Why rerunning failed.** The corrected script received a 400 error on its first call. With no seat available, the create-invite endpoint rejects the request, and it never buys an additional seat.

**Why editing was not an option.** A pending invite's address or role is changed by withdrawing the invite and creating another. Waiting would also have released the seats, once each invite passed its server-assigned `expires_at` and turned `expired`, but the hires were starting sooner.

**The repair.** The administrator withdrew the 40 invites with `DELETE /v1/organizations/invites/{invite_id}`. This worked because they were still `pending`, the only status that allows withdrawal. Each withdrawal returned a seat to the pool, and the corrected invites went through.

**Request budget.** The withdrawals counted toward the 100 requests per minute that Admin API endpoints share for each organization. The new invites did not, because invite creation has a separate allowance of 1,200 requests per hour. Exceeding either would have returned 429 Too Many Requests.